**Q: Can my MCP server accept ID tokens too? And how would I tell them from access tokens?**

No. A protected Model Context Protocol (MCP) server should accept only access tokens and never an ID token.

If your authorization server follows RFC 9068, check the token's `typ` header. It should be `at+jwt` or `application/at+jwt`. That check is conditional on RFC 9068, because many authorization servers put another value in `typ`. For this reason, the example servers in the MCP authorization guide don't check `typ` at all. If you started from one of those examples and your authorization server does follow RFC 9068, add the check yourself.